"No label found" is not enough, on its own, to justify an allow verdict for an upload in Inference hooks for Claude Enterprise. A Microsoft Purview label is plain text stored in the file, so a member with edit access could have altered or stripped it before uploading. A member who attaches a labeled file by accident is the case that an AI security server can catch this way; deliberate evasion is not. That is the limit of a sensitivity label rule in the beta file checks.